Before any release, a parking-spot finder app requires a rollback plan with one line per side effect. Its developer is filling out the plan for attaching a customer-managed encryption key (CMEK), an AWS KMS key from the company's account, to a workspace on Claude Platform on AWS. So far he has listed only the key.

A second line belongs there. Attaching a key also turns on Access Transparency for that workspace, unless it is on already, and Access Transparency can't be turned off. The rollback column for that line therefore reads "none," just as it does for the key, which can't be removed or replaced after attachment.

The plan's prerequisites should mention it too: the Compliance API has to be on and Anthropic has to have approved the organization for Access Transparency, or Anthropic can refuse to attach the key.